`capabilities.server_tools.code_execution.supported` is the Models API value that shows whether a Claude model accepts the code execution tool. Read it before sending a request to the Claude API. The similarly named top-level `capabilities.code_execution` value should not be used for this check. It answers another question: whether code running in the tool can call the request's other tools, as in programmatic tool calling.